The OpenAlex plugin for Claude includes three skills, named check-references, literature-search and research-landscape. All three work against OpenAlex, an index of scholarly research. The first verifies citations, the second finds papers on a topic, and the third maps the authors, institutions and other parties working on a topic.